A computer science student, Leo, is filling in the settings for a Claude Code hook he found in a tutorial group. He lists his project folders in the file and assumes the script will now restrict itself to them.

The file is the sample `.claude/my-plugin.local.json` for the Configuration-Driven Hooks pattern, in which JSON settings control a hook script, from the hook-development reference of the plugin-dev toolkit:

```json
{
  "strictMode": true,
  "maxFileSize": 500000,
  "allowedPaths": ["/tmp", "/home/user/projects"]
}
```

It has three keys. `strictMode` is a boolean, `maxFileSize` is a number, and `allowedPaths` is an array of paths. The example script that accompanies it reads only `strictMode` and `maxFileSize`. Leo's folder list therefore has no effect on that script as written, because nothing in it looks at `allowedPaths`.